Developers who are past the basics of Claude Code and want to automate parts of their sessions with hooks, meaning custom shell commands that fire on session events, have an advanced guide from Anthropic. It walks through all eight types of hook, the situations that call for each, their configuration and their debugging. Anthropic dated the guide December 11, 2025, and its title is "Claude Code power user customization: How to configure hooks".